**Packages for trying Claude image input in a notebook**

Three jobs come up in the Claude Cookbook's Python notebook on passing images to Claude (March 3, 2024): calling the Claude API, fetching a picture from a web address, and viewing pictures inline. The `anthropic` package covers the API call, `httpx` covers the fetch, and `Image` from `IPython.display` covers the preview, accepting `filename=` for a local file or `url=` for a link. One notebook line installs all of them:

```python
%pip install anthropic httpx IPython
```